**Questions and answers: the engineering side of Vambe's move to Claude**

Vambe is a Chilean startup that automates sales conversations for Latin American businesses. These answers draw on the Claude Platform case study about it.

*What was going wrong before Claude?*
There were three technical barriers. Previous models lost context partway through conversations, repeated information or struggled with regional language differences. Other models could not supply the nuanced judgment that lead qualification needs, such as separating a ready buyer from a browser. Vambe also required reliable handling of complex instructions for customer relationship management (CRM) updates, payments and appointment scheduling.

*Which model changed things?*
Sonnet 3.5 did, according to co-founder Diego Chahuán, who said that trying it at launch "felt like discovering fire." Vambe's product vision rested on function calling, in which agents execute actions instead of only responding. The team could then chain multiple API calls and handle edge cases once dismissed as impossible. It could also let the AI process payments or book appointments without human verification at every step.

*What did the developers use later?*
At the time of the case study, they were using Claude Opus 4.5 and Claude Code.

*What was the most significant improvement?*
The case study points to reliable AI-to-AI handoffs between agents. Multi-agent reliability passed 95%, and the average agent count per platform went from 1.0 to 2.3. Chahuán said the architecture went "from a technical limitation into our main competitive advantage."

*How did the workload shift?*
Debugging fell from 40% to 10% of the engineering team's workload, freeing 120 hours per month for building features. Customer onboarding dropped from seven days to three.